**Filtering Claude's history to `thinking` and `text` blocks now returns a 400**

*Before saving a Claude API turn, I keep only the block types that I recognize. The next request fails with this:*

```text
messages.{i}.content.{j}: `thinking` or `redacted_thinking` blocks in the latest assistant message cannot be modified. These blocks must remain as they were in the original response.
```

Your filter probably discards `redacted_thinking` blocks, which must go back too. This 400 `invalid_request_error` means that a thinking block was edited, reordered, or dropped from a run of blocks.

Don't limit the search to the newest turn. The message says `latest`, but the altered block can be in any assistant turn. Remove the filter from the saving path and send every assistant turn back exactly as it came.